`docker compose -p "${NEW:?}" down` is the cleanup for a failed check in steps 2–4 of a no-gap change to a Claude Enterprise MCP tunnel on Docker Compose. Those steps check the new proxy, the new tunnel client, and tool calls through the second Compose project, whose name is stored in `NEW`.

```bash
docker compose -p "${NEW:?}" down
```

Run it before any retry. Removing the project does not revert your edit, so undo or fix the edit right away. The first project, which is still serving, loads those same files the next time it restarts.